The `requires_action` stop reason on an `idle` Claude Managed Agents session can signal a memory store mount failure in a self-hosted environment, where your own worker runs the agent's tools. A worker claims a work item from Anthropic's work queue and mounts the session's memory stores at that point. If one of the stores can't be mounted, the worker fails the work item. No error event is emitted by the session, which simply sits `idle` with `requires_action`.